A reserved header name is enough to keep a self-hosted Claude Managed Agents 0.20.0 server from starting, and an underscore spelling doesn't avoid the check. This release converts underscores to hyphens when it reads custom header names, a change from 0.18.0. An entry written as `x_api_key` therefore ends up as the reserved `x-api-key`. Delete that entry from `inference.headers`, the setting where custom headers are defined, when you upgrade.